# Design note: what `anthropic` Python SDK 1.x retires, and what replaces it

Two removals in the 0.x to 1.x upgrade of the `anthropic` Python SDK differ a lot in the effort they ask for.

The first concerns a class. `LegacyAPIResponse` was the return type of `.with_raw_response` for sync and async clients alike, while `.with_streaming_response` used other classes. In 1.x the raw accessor adopts those same classes: `APIResponse` on the sync client, `AsyncAPIResponse` on async ones. Any import or type annotation naming `anthropic._legacy_response.LegacyAPIResponse` is rewritten to `anthropic.APIResponse` or `anthropic.AsyncAPIResponse`. Edits of this kind are mechanical.

The second concerns a whole interface. Text Completions, the single-prompt interface at `/v1/complete`, is gone from the SDK. That removes `client.completions.create()`, the `Completion` types, and the constants `anthropic.HUMAN_PROMPT` and `anthropic.AI_PROMPT`, and it applies to `AnthropicBedrock` as well. Every such call is ported to `client.messages.create()`. This is the upgrade's one non-mechanical change: a prompt string gets restructured into messages, and the code that handles results changes shape.

Streaming shows the change in shape. A completions call made with `stream=True` turns into `client.messages.stream(...)`, and the text is consumed from that stream's `text_stream`.

Logic that branches on `stop_reason` needs a look too. The values `"stop_sequence"` and `"max_tokens"` carry over to the Messages API, so branches testing for them remain. A response that finishes normally reports a value that completions code never saw, `"end_turn"`, and handlers should recognize it.